Field technicians at an elevator maintenance company carry aging laptops, and the developer asked to archive their Cowork conversations worries about extra background software slowing them down. She also assumes such an archive would list every file opened.

Both assumptions are off for Compliance API local sessions, a Claude Enterprise feature covering sessions on users' machines. Nothing is installed on the laptop. Anthropic records each conversation server-side as its requests reach the Claude API and collects nothing beyond what the client already sends.

That design sets the limit of the archive. A transcript shows what Claude was asked to do and what it returned, not what occurred on the device. File and network activity appears only through tool calls and tool results, so a wiring diagram that the session never sent, like any activity that doesn't reach the API, is not captured.